# A design study in order: from parametric check to trade study

Anthropic's claude-for-manufacturing plugin connects two skills, `design-space-explore` and `trade-study-report`, through a document called the variant manifest, which describes a set of design variants. The manifest's contract implies the following order of work.

**Before generation.** The parametric check runs first. According to the contract, the single biggest practical risk in `design-space-explore` is that a real production model turns out not to be properly parametric, so checking after generation is not acceptable. The outcome is stored in a `parametric_check` object with four fields:

```yaml
parametric_check:
  ran: true
  driving_parameters: ["wall_thickness", "rib_count", "fillet_radius"]
  requested_not_driving: ["hole_pattern"]
  external_references_present: true
```

**Generation.** `design-space-explore` produces the variants and the manifest that describes them. Its work stops there, because the skill does not run simulation.

**Evaluation.** An analysis tool or a person evaluates each variant and returns results. Those results are placed in `analysis_results` on the individual variant row, with no separate payload. The field is optional because evaluation happens outside `design-space-explore`.

**Reporting.** `trade-study-report` consumes the manifest and must tell three states apart. If no row has `analysis_results`, no analysis has been run; the skill still produces the scored comparison but clearly marks it judgment-based, not analysis-based. If only some rows have results, the analysis is partial; the skill scores what has been analyzed, reports the gap, and never imputes a score. If every row has results, the analysis is complete; the skill scores normally, citing each result to its source.